Verifying a Claude Tag setup is a set of short tests that an admin runs in Slack. Claude Tag is Claude working in a team's Slack channels, offered on Team and Enterprise plans. The tests can take place in a channel that Claude was added to at launch or in any other channel of the paired workspace. The first test, confirming that Claude responds, comes right after launch. The two remaining tests, one for a connected tool and one for GitHub, are run only when that tool or GitHub was actually connected.